**`anthropic-beta` on Claude Tag API requests**

`anthropic-beta` is mandatory on each request to the Claude Tag API, the beta API for Claude Enterprise organizations that manages Claude Tag in Slack. It takes this value:

```
anthropic-beta: experimental-claude-tag-2026-10-21
```

A request that omits it gets `404`, the same status a nonexistent endpoint would give. Code that uses an SDK, or commands under `ant beta:organization:claude-tag` in the `ant` CLI, need no manual setup, because both send `anthropic-beta` and `anthropic-version` on the caller's behalf.